**Q: We have a job that runs once a month. Will `agentpolicy shrink` flag the network rule it depends on?**

It will look unused if no session used it in the window. In the openshell-policy quickstart of anthropics/claude-quickstarts, `agentpolicy shrink --profile <name>` prints, as a diff of `policy.yaml`, the starting grants that no session used in the window, which is 14 days by default. Starting grants are the access that each session of that kind of agent begins with. A rule used less often than the window, such as a monthly job's, looks unused, and you keep it by not applying that part of the diff. The command also refuses when the evidence has holes.